Couples using a wedding-planning app often ask, "Are the florist, the band and the venue all free on June 14?" Those are three independent calendar checks. The developer, working with the Claude API, would like Claude to request them side by side. A different flow in the app takes a deposit and then confirms a booking, and there the calls should come singly.

Both wishes fall under parallel tool use, the Claude Platform feature for parallel tool calls. A developer can enable parallel calls, format them, and disable them. The availability check is a case for enabling them and formatting them properly in the message history. The deposit flow is a case for disabling them.

Whichever setting applies, a manual loop parses `tool_use` blocks and formats `tool_result` responses, while the SDK tool runner (beta on all models) runs the tools and manages conversation state automatically.